When a private MCP server demands its own authentication, placing it behind a tunnel does not satisfy that demand. The user still provides the auth, just as for an MCP server reached without a tunnel. Encryption of the traffic in transit and authentication to the upstream server are separate matters, and according to the mcp-tunnels plugin's `/create-docker-mcp-tunnel` command, only the first is supplied by an Anthropic MCP tunnel.